The speed-to-lead skill in Anthropic's Small Business plugin produces a digest for scheduled runs. It opens with the inquiry count and two times, lists four sections in a fixed order, and ends with anything unavailable that run.

```
## Inbound — <period>

<count> inquiries · median time to draft <time> · oldest draft waiting <time>

🔥 <n> need you now
   - <name, company> — <one line> → <action> (paged <channel> at <time>)

✎ <n> drafted, waiting for your approval
   - <name> — <what they wanted> · draft proposes <meeting time>
   - <name> — unclear, draft asks <the question>
   - <name> — out of scope, draft refers to <referred to>
   Say "send the qualified ones" or "send all" to approve this batch.

⚑ <n> held, no draft
   - <name> — <what the message asked for> → verify by <channel on file>

✓ <n> approved and sent since the last digest
   - <name> — <what they wanted> · <meeting time, if booked>

<Anything unavailable this run.>
```